# How to run stable and early-access channels for a Claude Code plugin

A release channel in Claude Code is a separate plugin marketplace, meaning a separate `marketplace.json` catalog, whose entry points at its own ref (a branch or tag) of the same plugin. These steps set up two channels for a plugin called `code-formatter`.

**1. Write the stable catalog.**

```json
{
  "name": "stable-tools",
  "owner": { "name": "Your Org" },
  "plugins": [
    { "name": "code-formatter", "source": { "source": "github", "repo": "your-org/code-formatter", "ref": "stable" } }
  ]
}
```

**2. Write the early-access catalog under another name.**

```json
{
  "name": "latest-tools",
  "owner": { "name": "Your Org" },
  "plugins": [
    { "name": "code-formatter", "source": { "source": "github", "repo": "your-org/code-formatter", "ref": "latest" } }
  ]
}
```

The top-level `name` values must differ. Claude Code identifies a marketplace by `name`, and one user can't have two marketplaces of the same name registered together.

**3. Make the refs distinguishable.** Set different versions in the `plugin.json` on each ref, or omit `version` so that the commit SHA separates them. Update detection works by comparing versions, so moving `stable` to a newer commit while its version string stays fixed keeps users on their cached copy.

**4. Host both catalogs and decide who chooses.** Each user can add the marketplace they want: adding `stable-tools` installs `code-formatter` from the `stable` branch, and adding `latest-tools` installs it from `latest`. If channels should follow user groups and not personal choice, an admin gives each group the `extraKnownMarketplaces` settings entry that matches its channel.